If a part deleted from a Claude 3D Builds design is confidential, the design should be shared as STL or 3MF, because one export format can retain a little data from removed parts. That format is STEP, the one meant for other CAD programs. It has two further limits: feature history is left out while the shapes are kept, and meshes like scans or sculpted figures cannot be exported in it. Claude 3D Builds is available in beta to Pro, Max, and Ultra subscribers.